The `default` alias in Claude Code does not always resolve to the model listed for your account type. When an admin has set an organization default model, `default` resolves to that model, which requires v2.1.196 or later and is subject to restriction checks. It can also resolve to the model you set with `ANTHROPIC_DEFAULT_MODEL`, under certain conditions, or to the model recorded on your account. When managed settings enforce the allowlist, `default` can resolve to another model in `availableModels`.